Typed classes cover every response in a used-textbook marketplace's backend, except the one that reports a finished script. The developer currently stores it as an unparsed string. The script comes from programmatic tool calling, where Claude calls the app's tools from code in a code execution container (tool version `code_execution_20260120` or later). The Claude API reports a completed run in this shape:

```json
{
  "type": "code_execution_tool_result",
  "tool_use_id": "srvtoolu_abc123",
  "content": {
    "type": "code_execution_result",
    "stdout": "Top 5 customers: [...]",
    "stderr": "",
    "return_code": 0,
    "content": []
  }
}
```

Two nested classes model it. The outer block's `tool_use_id` is the `id` of the `server_tool_use` block that ran the code, which links a result to its script. The inner `code_execution_result` object has `stdout`, holding whatever the script printed, along with `stderr`, `return_code` and its own `content` array.